**Why the oc-status skill exists**

The oc-status skill in Anthropic's litigation-legal plugin (repository anthropics/claude-for-legal) states its own rationale: writing the same status-request email to outside counsel each week across 5–15 matters is "mechanical cognitive tax." Three things stay consistent from week to week. The content covers status, decisions pending and a budget check. The audience is the outside counsel lead partner. The tone follows the house outside-counsel-directive style. Under this division of work, the skill produces the drafts, while counsel reviews them and does the sending.